A nonprofit's operations manager looks after her organization's Claude account on a Team plan. One morning the admin area looks rearranged, and she wants to know whether this is a glitch or a deliberate change before she emails the director about it.

It is deliberate. On Dec 10, 2026, Anthropic posted an entry in the Claude changelog titled "Organization settings has a new menu." The entry said that the new Organization settings menu for Claude was rolling out on Team and Enterprise plans, and her Team plan is one of those two account types.

She can confirm it by comparing her screen with the entry's description: pages grouped into collapsible sections, with search and a notifications bell at the top of the page. If her screen matches, she has the new menu.